# From "Helps with PDFs." to a useful summary

"Helps with PDFs." tells an agent little about a skill, and the Agent Skills specification treats it as a poor example:

```yaml
description: Helps with PDFs.
```

The good version for the same subject reads: "Extracts text and tables from PDF files, fills PDF forms, and merges multiple PDFs. Use when working with PDF documents or when the user mentions PDFs, forms, or document extraction." It spells out extraction, form filling and merging, then adds when the skill should be used. Both texts are values for the required `description` field in the YAML frontmatter of `SKILL.md`.